The Secret `tunnel-setup` can go once a Helm install of a Claude Enterprise MCP tunnel is running, since the install no longer needs the setup token. If you stored a token for the install, delete the Secret first, using your install name if it isn't `mcp-tunnel`:

```bash
kubectl -n mcp-tunnel delete secret tunnel-setup
```

Keep `certificates.setupTokenSecret` as it is; later upgrades and syncs work with the Secret gone. The token isn't revoked by this deletion, so an Owner must still revoke it. Docker Compose installs skip both the Secret and the command.